**Idle poller or reachable endpoint? Deciding whether webhooks should wake your self-hosted worker**

A self-hosted worker for Claude Managed Agents (beta on the Claude API and Claude Platform on AWS, header `managed-agents-2026-04-01`) claims sessions from a queue and runs their tool calls on your infrastructure. An always-on worker polls continuously and makes only outbound HTTPS requests. A webhook-triggered worker avoids that idle polling, and the questions below show what it asks of you in return.

*Can Anthropic reach an endpoint of yours?* The pattern depends on it. You define a webhook endpoint in the Claude Console, subscribe it to `session.status_run_started`, and start the worker when that event arrives.

*Are you using an SDK?* The Python, TypeScript, and Go SDKs support webhook triggering, and the `ant` CLI does not. On Claude Models on Google Cloud (Anthropic managed), you implement your own worker instead of using either.

*Can the host hold one more credential?* Besides `ANTHROPIC_ENVIRONMENT_ID` and `ANTHROPIC_ENVIRONMENT_KEY`, it needs `ANTHROPIC_WEBHOOK_SIGNING_KEY` (a value starting `whsec_`) to verify incoming payloads.

*Are you ready to claim work yourself?* Your handler drains the queue and passes each claimed work item to `handle_item()` in Python, `handleItem()` in TypeScript, or `HandleItem()` in Go. The method fetches skills, executes tool calls, posts the results, and returns.

*Do sessions use memory stores?* Mounting them takes the work item's per-session secret. A worker polling with `run()` (Go: `Run()`) has it already, but your handler must supply it as `work_secret`, `workSecret`, or `WorkSecret`.

*Is a shared filesystem acceptable?* Anthropic's sample handler runs all items in one process, and items from separate deliveries run concurrently. They share `/workspace` and `/mnt/memory`, so sessions attaching the same memory store need isolation planning. A sandbox per session offers a fresh filesystem when you need stronger isolation.